**I lead an engineering team and want to know what ground Anthropic's "Claude Code Best Practices: Power User Insights from Lightspeed Portfolio Companies" webinar covers before I watch it. What are the topics?**

Anthropic's description of the on-demand webinar lists four. The first is advanced Claude Code techniques, shown through power users' real implementations of subagents, hooks and multi-agent workflows. The second is ROI (return on investment) and workflow transformation, with quantified productivity gains and before/after comparisons of development processes. Scaling adoption strategies come third: how senior engineers move teams from individual contributor workflows to AI supervision. The fourth is best practices from the field, described as proven patterns from companies spending $10k+/year on Claude Code.